**How to clear your own organization's keys from a `limited` sandbox setup**

This procedure applies to Claude Managed Agents (beta) sessions that use a `limited` cloud sandbox. Run it after the main migration of Claude API calls out of the sandbox. It targets keys owned by the session's organization, meaning the organization that runs the session. Treat it as its own piece of work.

1. **Locate the keys.** Search the files, repositories, agent prompts, and deployments that your sessions use. The strings `ANTHROPIC_API_KEY` and `sk-ant-` help to find API keys.
2. **Open your vaults as well.** A key saved as a vault credential is in scope. Vault storage is no reason to keep one of these keys.
3. **Find the remaining calls.** Identify the sandbox code that still calls the Claude API with each key.
4. **Relocate each call.** If the agent needs the result during the session, use a narrow custom tool that your application runs and whose input it checks. A self-hosted worker belongs on your own infrastructure. Calls that pass work between agents can use multiagent orchestration, provided the agents can run in the session's organization and safely share one sandbox, its files, and its vault credentials. Everything else can run from your own machine, CI, or servers.
5. **Remove the keys,** including the copies held in a vault.

One property of these credentials is worth knowing while you work: when sandbox code calls the Claude API with an API key or access token from the session's organization, the agent's tool settings, approvals, and budget do not apply to that call.